An existing Anthropic commitment and pay as you go are the two ways to cover Claude usage in Mintlify, a documentation platform, after linking a Claude Platform organization that Anthropic bills directly. Not every credit applies, since some can't be used this way. A subscription charged by Mintlify also stays outside the arrangement and is billed separately. These are the terms of linked billing, a beta feature described in Mintlify's Claude Marketplace listing.